Search engines reward depth, according to Anthropic's marketing plugin, and that is the reason it gives for covering a topic comprehensively. Two further practices accompany this one: writers can look at "People Also Ask" to find related questions worth answering, and content that performs well should be updated and refreshed on a regular basis. All three recommendations belong to the guidance on integrating content with SEO in the plugin's content-creation skill.